**How to get and refine a visual from Claude in chat**

Anthropic announced in-line charts, diagrams and visualizations for Claude's chat conversations on March 12, 2026, as a beta. The steps below follow Anthropic's description of the feature.

1. **Check where the feature is offered.** At the March launch, Anthropic said it was available on all plan types. An update dated April 22, 2026 added that it was available in Claude Cowork on all paid plans.

2. **Ask a question.** Anthropic said the feature would be on by default, and Claude decides when a topic calls for a visual. In one of Anthropic's examples, asking how compound interest works brings back a curve to play around with.

3. **Request a visual directly when you want one.** Anthropic suggested queries such as "draw this as a diagram" or "visualize how this might change over time".

4. **Interact with the result.** In Anthropic's second example, a question about the periodic table leads Claude to build an interactive visualization in which you can click around for more details.

5. **Keep shaping it.** After Claude has created something, you can ask for adjustments or ask to dig in deeper. Claude can tweak and modify its custom charts and diagrams as the conversation develops.